Two things go wrong for a maintainer after a change to the Anthropic Python SDK: a test fails although the code only emitted a warning, and some recorded expected outputs are now out of date. Both have answers in the CLAUDE.md of the anthropic-sdk-python repository.

The first is by design. pytest runs with `filterwarnings = error`, so a new warning fails the suite.

The second concerns snapshots, the expected values the tests compare against. The suite runs under xdist, so a snapshot refresh needs the `-n0` flag:

```sh
./scripts/test --inline-snapshot=fix -n0
```

To refresh HTTP snapshots, he adds `--http-record`:

```sh
./scripts/test --inline-snapshot=fix -n0 --http-record
```

The pytest arguments are passed through `./scripts/test`, which is the entry point the repository asks contributors to use.